The AWS API MCP Server, which lets AI assistants work with AWS resources through AWS CLI commands, is described in its Claude marketplace listing as "a secure bridge." By that listing's account, the server enables three kinds of activity: creation, updates and management. The listing gives its scope as all AWS services. Both the description of the server as secure and the breadth of its coverage are the listing's own claims.